Pull requests that come from a fork get special handling when Claude works on them in GitHub. Claude's pushes go to a `pr-N` branch in the user's repository and leave the fork's own branch unchanged, and the documented warning is to keep that branch away from CI that holds secrets. Claude Code Action (anthropics/claude-code-action) handles fork PRs only when `allow_fork_prs` is `true`.